**Taking a Claude Code background session off the list while keeping its transcript**

A background session can be dropped from the list in Claude Code without losing the conversation, since the transcript remains on the user's machine and `claude --resume` can still reach it. One exception to a smooth removal exists: the session's worktree can cause Claude Code to refuse the deletion. The command for this is `claude rm` followed by the session ID, such as `claude rm 7c5dcf5d`.